**What shape does the `budget` field take when creating a Claude Managed Agents session? I was planning to set the cap in euros.**

Euros won't work for now: `USD` is the only currency that Claude Managed Agents (beta) currently supports for a session budget, the spending cap attached when a session is created. The object itself has two parts. Its `type` is always `limit`. Its `max_list_cost` is a nested object that holds an `amount` and a `currency`. A complete value looks like this:

```json
{
  "type": "limit",
  "max_list_cost": {"amount": "125", "currency": "USD"}
}
```

Here `amount` is a string counting US cents, which makes this a $1.25 cap on the session's list cost, meaning its consumption priced at public list rates.